It is late, and Kevin has not yet worked out when his client's appeal filing is due. He hopes the clinic's tracker will simply calculate the date for him.

It will not. The `deadlines` skill in Anthropic's claude-for-legal legal-clinic plugin tells Claude not to compute or verify due dates; that work stays with the student and supervisor. What it applies is a rough plausibility check, called a sanity band, that compares an entered date with typical ranges for the filing type. The band is meant to catch gross errors in the student's own math and is no substitute for computing against the rule. Kevin can still log the item tonight by entering a placeholder, which the skill writes as:

```
due: [VERIFY]
```

No band check runs on that entry, because the check needs a concrete date.